**What will the report look like if I run `/performance-report` and paste in a big pile of metrics?**

The performance-report skill in Anthropic's Marketing plugin gives Claude four formatting instructions. Data is presented in tables. Key numbers and trends are set in bold. The executive summary stays concise, so that it is suitable for forwarding to leadership. The fourth is conditional and applies to you: if the user provided a lot of metrics, Claude is told to include a "detailed appendix" section for the granular data. Your large data set should therefore produce a short summary, tables of data and an appendix that holds the fine detail.